**Q: Does the link-review command in claude-cookbooks get open shell access? I assume it can run anything through Bash.**

No, its tool list is much narrower than that. The `allowed-tools` line in the frontmatter of `.claude/commands/link-review.md`, in the anthropics/claude-cookbooks repository, names only three GitHub CLI (`gh`) commands:

```yaml
allowed-tools: Bash(gh pr comment:*),Bash(gh pr diff:*),Bash(gh pr view:*)
```

Each entry is a Bash pattern tied to one pull request subcommand: `gh pr comment`, `gh pr diff` and `gh pr view`. No other tool or shell command appears on that line. The first of the three, `gh pr comment`, is also the command that the file tells Claude to use when it posts its review on the pull request.